An intern on a climbing-gym app spots the word "legacy" beside the model that writes route descriptions and files an urgent ticket: the feature is about to go dark. The lead developer has to decide whether this is a weekend emergency.

It is not. The app calls `claude-opus-5`, and Claude Opus 5 has the status Active (legacy), which means it is still available while a newer model has become the current one. It was released on July 24, 2026, and its retirement will come no sooner than July 24, 2027, one year after release. That date is the earliest possible retirement, not a fixed shutdown day.

The ticket deserves a rewrite rather than deletion. Developers on Claude Opus 5 should consider migrating to Claude Opus 5.6, the current Opus model, so the lead can schedule that move as ordinary planned work.